Disable API Key is an endpoint of the Claude API, listed among the beta organization endpoints, that turns one of an organization's API keys off. The key stays off until it is enabled again. While it is off, its `status` is `inactive` and requests that use it are refused. Because the change lasts only until the key is re-enabled, Disable API Key suits stopping a key temporarily. The route is `POST /v1/organizations/api_keys/{api_key_id}/disable`.